**`archive` has no inverse**

`archive` is a one-way operation on a Claude Managed Agents memory store (beta), the container that carries an agent's memories across sessions. No unarchive call exists to reverse it. In Python:

```python
client.beta.memory_stores.archive(store.id)
```

From that point the store is read-only and new sessions cannot attach it. It also drops out of store listings, appearing only when `include_archived` is set to `true`.